Years of editing server configs have trained Svetlana's fingers to tap `jj` to leave insert mode and to press `s` to replace a character. She uses vim mode in Claude Code and wants both habits to work there.

Two releases cover them. Claude Code 2.1.208 added the `vimInsertModeRemaps` setting, which maps two-key insert-mode sequences such as `jj` to Escape in vim mode. Svetlana uses that setting so that typing `jj` in insert mode acts as the Escape key.

Claude Code 2.1.211 then changed Vim mode so that `s` and `S` work in NORMAL mode, matching vim behavior. Lowercase `s` substitutes a character, and uppercase `S` substitutes a line. On 2.1.211 or later, Svetlana has both: `jj` through the setting, and `s` and `S` in NORMAL mode.